Picture three saves on one security control on the Security posture page: a first Accepted risk, then Completed, then Completed again. The Activity Feed of Anthropic's Compliance API labels the first `attested`, since the control had no attestation, the second `changed`, and the third `renewed`, all in the `action` field of `org_security_control_attestation_updated`. Had the third save been recorded on or before October 23, 2026 (UTC), judged by `created_at`, it could be labeled `changed` instead, with identical `status` and `previous_status` revealing that the value stayed the same.